# How to run a dev server and the iOS Simulator from Claude Code's macOS sandbox

On macOS, the Claude Code sandbox needs two settings under `sandbox.network` before sandboxed commands can serve on a port and talk to the iOS Simulator.

**1. Allow listening and localhost connections.** `allowLocalBinding` is a Boolean that defaults to `false`. At that default, a sandboxed command on macOS can neither listen on a port nor connect directly to servers on localhost. Set it to `true`, and commands can listen on any local address and connect to any localhost port.

**2. Allow the service lookups.** Tools that communicate over XPC, such as the iOS Simulator or Playwright, need their services named in `allowMachLookup`. This array, unset by default, lists additional XPC and Mach service names that the macOS sandbox may look up. One trailing `*` matches a prefix, and `"*"` on its own matches every service.

**3. Combine them in settings.json.**

```json
{
  "sandbox": {
    "network": {
      "allowLocalBinding": true,
      "allowMachLookup": ["com.apple.CoreSimulator.*"]
    }
  }
}
```

The pattern covers every service under the `com.apple.CoreSimulator.` prefix.

**4. Account for the exposure.** A command that listens on a non-loopback address accepts connections from other machines. An unauthenticated localhost service, such as a debugger, can act for the command outside the sandbox. Each listed Mach or XPC service is also reachable outside the sandbox, which doesn't confine what the service does for the command.

On Linux and WSL2, `allowLocalBinding` has no effect, because every sandboxed command has its own loopback interface.